**Newbie here. How do I get Claude ready for the "Exploring AI's Impact on Your Curriculum" exercise in Claude Academy's teaching AI Fluency course?**

Open a new conversation with Claude, or continue one from the course's previous lessons. Then set it up in three steps:

1. Give Claude the transcripts from the course.
2. Describe your teaching and disciplinary context, and explain that you're analyzing AI's impact on your specific discipline.
3. Tell Claude you'll be creating a position paper that articulates your perspective on these changes.

After pasting in the transcripts, you might write: "I teach introductory accounting. I'm analyzing how AI affects my discipline, and I'll be writing a position paper with my perspective on these changes."